# Three naming mistakes in a skill's frontmatter

Capital letters, a leading hyphen and a doubled hyphen each make a skill identifier invalid under the Agent Skills format. One example of each mistake follows:

```yaml
name: PDF-Processing  # uppercase not allowed
```

```yaml
name: -pdf  # cannot start with hyphen
```

```yaml
name: pdf--processing  # consecutive hyphens not allowed
```

Writing `pdf-processing` avoids all three problems, and `data-analysis` and `code-review` are acceptable for the same reasons. The place where these values are written is the required `name` field in the YAML frontmatter of `SKILL.md`.